An immunology postdoc has just received her first experiment measuring which stretches of DNA are open in thousands of individual cells. She needs to reduce the data to something she can cluster, remove differences between samples, and compare groups of cells, and she wants one guide for all three.

Anthropic's knowledge-work-plugins repository on GitHub has one. Its Bio-Research plugin, a package for life science researchers that works with Cowork or installs directly in Claude Code, contains a skill called scvi-tools. Among that skill's reference files is `atac_peakvi.md`, found at `bio-research/skills/scvi-tools/references/atac_peakvi.md`. The file covers single-cell ATAC-seq (scATAC-seq) analysis with PeakVI, a deep generative model for this kind of data. Its three stated purposes match her three needs: dimensionality reduction, batch correction and differential accessibility. It proceeds in numbered steps with Python code, beginning with loading and quality control.